A security engineer named Yusuf wanted to know whenever Claude Code's configuration was edited while a session was running, and for some settings he wanted to stop the edit from going through. His stopgap was a nightly job that compared config files, which noticed changes hours late and prevented nothing.

The `ConfigChange` hook event fits both goals. Hook events are points at which Claude Code triggers a hook that you have configured, and this one fires when configuration files change during a session. It was added in Claude Code 2.1.49 (February 19, 2026) to enable enterprise security auditing and optional blocking of settings changes. Yusuf could attach a hook to `ConfigChange` that recorded each change for audit. Blocking is optional, so he could use the event for auditing alone or also block the settings changes he did not want.